**Comparison: two ways a sampling server could reach other servers' tools**

Among the out-of-scope follow-ups in SEP-1577 (Sampling With Tools, created 2025-09-30), two would let a Model Context Protocol (MCP) server's sampling request, its call to the client for model output, benefit from tools on other MCP servers. They differ in who makes the call.

| | Client calls the tools | Server calls the tools |
| - | - | - |
| Mechanism | The end user allowlists other servers' tools | The client exposes tools that the server lists and calls |
| Where the loop runs | In the client | In the server's tool loop |
| Protocol effect | Technically no spec change | A more peer-to-peer relationship |

In the first approach the server asks for nothing. A client might show a tool selection UI during sampling approval and enable the requesting server's tools by default. For the case where servers should have a say, the SEP imagined `CreateMessageRequest.params.allowImplicitToolCalls` with the values `"none"`, `"thisServer"` and `"allServers"`, a hypothetical parameter possibly similar to the intended semantics of `includeContext` set to thisServer or allServers. The SEP attached a warning about high potential for privacy leaks and abuse, which might call for a classifier. Its example was a mistaken approval of Gmail MCP tool delegation, after which the server could reach the user's private emails through sampling.

In the second approach the client forwards other servers' tools, maybe under namespaces so that they aggregate seamlessly. Client and server semantics would start to lose weight, and a client could in turn ask a server for sampling. The protocol layer would be symmetric while the transport layer kept its direction, as with POST requests in HTTP transport.